Marta runs a small translation business and keeps re-explaining the same client's style rules every time she starts a task in Claude Cowork. She also wants to continue that work from her laptop at home.

Projects in Claude Cowork fit this need. A project groups related tasks into a dedicated workspace with its own files, context, instructions, and memory, and classic projects behave the same in Cowork as in Claude. New projects made in Cowork are saved to her Claude account, so her other devices can pick them up.

One exception matters if Marta is on a Team or Enterprise plan without Chat and Cowork unified, the setting that turns on the combined chat and Cowork experience. In that case, a project she creates from an existing folder on her computer stays on that computer and isn't saved to her Claude account.